# Runbook: the client assertion file for Sign in with Claude

**Scope.** This runbook is for operators of a Python back end that authenticates to `auth.claude.com` with a client assertion.

**Service status.** Sign in with Claude is a Beta Service: prerelease software provided under your agreement with Anthropic, such as the Commercial Terms of Service, and the Service Specific Terms. Endpoints, parameters, and behavior can change during the beta, and it might not be suitable for production use.

**What the file holds.** A client assertion is a short-lived JSON Web Token (JWT). Your own identity provider issues it.

**Configuration.**

1. Point the `CLIENT_ASSERTION_FILE` environment variable at the path of the file holding the JWT.
2. Open the app's **Client authentication** tab and note the **Expected audience**. The JWT's `aud` claim must be that value.
3. Install `httpx` and `authlib`. No SDK covers `auth.claude.com`, so the code makes its own HTTP calls.
4. Fill in the constants. The client ID is copied from platform.claude.com after you register the OAuth app.

```python
import os
from pathlib import Path

AUTH = "https://auth.claude.com"
CLIENT_ID = "clid_01ABcDeFgHiJkLmNoPqRsTuV"
REDIRECT_URI = "https://app.example.com/claude/callback"


def client_assertion() -> str:
    return Path(os.environ["CLIENT_ASSERTION_FILE"]).read_text().strip()
```

**Rotation.** The file's contents rotate. For that reason `client_assertion()` opens the file each time it runs. Keep it as a function called per request: a value read once at startup would still be the earlier JWT after the file has changed.

**When reviewing a deployment.** Confirm that the variable names the right file, that `aud` matches the tab, and that no code stores the function's result for reuse.